**Where does my API key go when I call Get Invite? I assumed I would append it to the URL.**

It goes in a request header. The Claude API reference example for Get Invite (`GET /v1/organizations/invites/{invite_id}`, a beta organization endpoint that fetches an invite by ID) sends the key as a bearer token, meaning the `Authorization` header holds the word `Bearer` followed by the key:

```bash
curl https://api.anthropic.com/v1/organizations/invites/$INVITE_ID \
    -H 'anthropic-version: 2026-10-21' \
    -H "Authorization: Bearer $ANTHROPIC_API_KEY"
```

The only variable part of that URL is the invite ID. The key comes from the `ANTHROPIC_API_KEY` environment variable, and the header is wrapped in double quotes so that the shell expands it.